`/revise-claude-md`, the command in Anthropic's claude-md-management plugin that records learnings from a Claude Code session, tells Claude to decide where each addition belongs. It names two destinations. `CLAUDE.md` holds team-shared content and is checked into git. `.claude.local.md` holds personal, local-only content and is gitignored, which keeps it out of version control. The choice is made for every addition individually.